Kling 3 Pro has no `audio_urls` continuity, the QuickDesign skill for @quickdesign/cli warns, so each segment it generates comes with a fresh voice. A Kling video built from several segments is therefore voice-incoherent, with the voice not holding steady from one part to the next, unless an external pipeline combining text-to-speech (TTS) and lipsync is used.